# Briefing for in-house counsel: who does what in `/matter-intake`

**Subject.** `/matter-intake` is the skill for opening a new matter in litigation-legal, a plugin in Anthropic's claude-for-legal GitHub repository. This briefing covers which people it records and which decisions stay with the legal team.

**People named in the log.** The row that the skill adds to `_log.yaml`, the plugin's matter log, has two blocks devoted to the people working on the matter. The `internal_owners` block lists `business_lead`, `hr_partner` and `comms_contact`. The `outside_counsel` block holds `firm`, `lead`, `email` and `engagement`, shown here with the skill's sample data:

```yaml
  outside_counsel:
    firm: "Wilson Sonsini"
    lead: "J. Reyes"
    email: "jreyes@wsgr.example.com"
    engagement: signed
```

**Conflicts clearance.** The skill does not perform the conflicts check. Clearance happens in the system or the judgment declared in the house practice profile. The skill's part is to record the result, the status, the method and the entities checked. If counsel says "cleared," that answer is accepted at face value and its metadata is captured.

**Legal hold.** A missing hold is flagged during intake, but the skill does not issue it. Issuing the hold falls to the user.

**Choice of next step.** The skill tells Claude to finish with a next-steps decision tree, as defined in the `## Outputs` section of the plugin's CLAUDE.md. The defaults are draft the X, escalate, get more facts, watch and wait, and something else. Those five branches are a starting point to be tailored to what the skill just produced, and they do not lock in the options. In the skill's words, "The tree is the output; the lawyer picks."